A developer holding AWS credentials (access key ID, secret access key and session token) can fetch one skill version by signing the request with SigV4. The region appears in both the hostname and the signing string, and the workspace goes in the `anthropic-workspace-id` header:

```bash
curl https://aws-external-anthropic.$AWS_REGION.api.aws/v1/skills/$SKILL_ID/versions/$VERSION \
    -H 'anthropic-version: 2026-10-21' \
    --aws-sigv4 "aws:amz:$AWS_REGION:aws-external-anthropic" \
    --user "$AWS_ACCESS_KEY_ID:$AWS_SECRET_ACCESS_KEY" \
    -H "x-amz-security-token: $AWS_SESSION_TOKEN" \
    -H "anthropic-workspace-id: $ANTHROPIC_AWS_WORKSPACE_ID"
```

That command is the Get Skill Version call on Claude Platform on AWS.